**Comparing Three Recruiter BFF Skills That Deal with Job Openings**

Three skills in Recruiter BFF, a job search plugin in the Claude marketplace, concern job openings: find-jobs, evaluate-role and job-search-automation. A skill here is a named component of the plugin that handles one kind of request. According to the plugin's listing, they differ in what they work on and when they act.

| Skill | Works on | Produces |
|---|---|---|
| find-jobs | Saved searches, company job site searches and the watchlist | Matches, filtered against what the user wants |
| evaluate-role | One job posting | A score and a straight apply-or-skip answer |
| job-search-automation | Reminders and scan schedules | Reminders, scheduled scans, and an explanation of what a fully automatic job search would take |

Breadth separates the first two. A find-jobs scan draws on several kinds of searches and narrows the results, while evaluate-role takes a single posting and measures it against the user's background and what they want. The user brings that posting by pasting a job description or a posting link and asking whether to apply.

Timing separates find-jobs from job-search-automation. The scan in find-jobs is on demand, running when the user requests it. Scheduled scans are set up by job-search-automation, which is used when someone says things like "check in with me on Mondays," "remind me," or "set up reminders."